DevExpress Report Designer Expert is the agent included in Dx Reporting, a DevExpress XtraReports plugin in the Claude marketplace. The listing describes it as an expert agent for creating and modifying DevExpress XtraReport layouts in Visual Studio and JetBrains Rider. It works with `.Designer.cs` files and with the Report Designer surface.